When a fitness-coaching app moves a chat from Claude Opus 5.5 to Claude Opus 5.6, it also loads a reworded system prompt tuned for the newer model. Some of those switched requests come back with a 400 error.

The prompt swap is the cause. Both models have preserved thinking, which ties each thinking block (reasoning returned from an earlier turn) to `system`, `tools` and all earlier messages. The prefix check fails when any of these differ, and the request can get a 400 error. During a switch, the app should change the model ID and hold the system prompt, tools and earlier messages constant.

There is one exception: a switch to a model that doesn't accept system messages. Any switch can pick such a model, including one made by a router or a fallback, so the code has to allow for that case.